**Can I save the Asana connector now and choose channels afterwards?**

*I figured a new Claude Tag connector starts off everywhere and I'd enable it channel by channel. I only want Asana in a couple of channels.*

It works the other way round. In Claude Tag, the first credential you add for a service such as Asana from the Claude's connectors tab becomes active in every workspace and every channel as soon as you save it. Clicking **Connect** on the form is that save. If you want Claude's Asana access to reach fewer places, work out where the new connector applies and arrange the narrower reach before you save, rather than planning to tighten it later.